On Monday, a sales rep finds that the pricing workspace everyone at her company used in Claude is no longer open to her. A teammate who was added to it by email still gets in. The owner of their Claude Team organization says he changed a setting on Friday and has already restored it.

The cause is the "Public projects" setting for classic Claude projects on Team and Enterprise plans. Turning it off for the organization makes existing public projects private, and people who had access only because a project was public lose that access. Turning off "Share projects" has this effect too, since it also switches off "Public projects".

Restoring the setting doesn't reverse the change: those projects stay private when sharing is turned back on. The project's creator can now share it with the rep by email or make it visible to the whole organization again.